**`data`** is the array of transcript turns returned by the Claude Compliance API's `GET /v1/compliance/apps/sessions/local/{local_session_id}/messages`. Every entry has `type` set to `compliance_local_session_message` and a `created_at` timestamp in RFC 3339 format, UTC. Entries are in call order: oldest call first by default, newest call first with `order=desc`. The messages belonging to one call carry that call's timestamp and follow each other in transcript order. A page boundary can fall between them, so one call's messages may span two pages.